On the wall of a trivia-game studio, a status screen shows whether last night's bulk question-writing job has finished. The developer assumes that the screen's AWS role sees progress only and that the generated questions need some further permission.

On Claude Platform on AWS, that second permission does not exist. One IAM action, `aws-external-anthropic:GetBatchInference`, authorizes two Message Batches routes: `GET /v1/messages/batches/{id}`, which returns a batch's metadata, and `GET /v1/messages/batches/{id}/results`, which downloads its results. A principal (an IAM identity, such as this role) that can read the first can call the second.

The managed policies `AnthropicReadOnlyAccess`, `AnthropicInferenceAccess` and `AnthropicLimitedAccess` each contain a `Get*` wildcard that includes this action. Attaching any of them to the screen's role therefore lets it download the questions too.